# Glossary: who can do delegated work in Claude Managed Agents

These terms belong to the `multiagent_20261001` type of an agent's `multiagent` block. The type is in beta under the `managed-agents-2026-04-01` header and is not accepted on Amazon Bedrock, where advisor models are also unavailable.

**Roster.** The list `subagents.predefined_agents`, naming existing agents that the agent delegates to. It is optional and holds up to 20 entries.

**Workflow agent list.** The list `workflows.predefined_agents`, naming existing agents that a workflow run may use. It is independent of the roster, shares the roster's entry forms, and has its own limit of 20.

**Inline agents.** Agents that are defined on the spot instead of being created in advance. An `inline_agents` member exists under both `subagents` and `workflows`, and each defaults to `{"type": "enabled"}`. The one under `subagents` lets the agent delegate to agents it defines itself in addition to its roster. The one under `workflows` lets a workflow define agents of its own.

**Dynamic workflow.** A program the agent writes to run many agents in phases and combine what they return. It works with a roster and an advisor present, and equally with neither, since an enabled `workflows.inline_agents` allows the workflow to supply its own agents.

**Advisor.** A model that the agent consults mid-turn. It is switched on with `advisor: {"type": "enabled", "model": ...}` at the top level of the block and is disabled if omitted on create. A `{"type": "advisor"}` entry has no place in the roster on this type.